A Windows app built on the Zoom Video SDK has to handle each screen share from start through pause, resume and stop. With the Canvas API, the SDK renders the shared screen directly into a window handle. The partner-built Zoom plugin, found in Anthropic's knowledge-work-plugins repository, covers this lifecycle with one complete C++ class in its screen share subscription guide. That class subclasses `IZoomVideoSDKDelegate` and is constructed from the SDK pointer and a share window, and its name is `ScreenShareManager`:

```cpp
ScreenShareManager(IZoomVideoSDK* sdk, HWND shareWindow)
    : sdk_(sdk), mainShareWindow_(shareWindow) {}
```